**Design note: a math tutor chatbot on the Claude API (Python)**

*Goal.* Students type questions such as "How do I solve 5x + 2 = 3 for x?" and the chatbot, built on Claude, acts like a real tutor rather than handing over the answer.

*Required behavior.* The tutor begins with hints, not complete solutions. It walks the student through a problem patiently and step by step. When an example would help, it shows the solution to a similar problem.

*Unwanted behavior.* Two responses are ruled out: giving the direct answer immediately, and telling the student to just use a calculator.

*Mechanism.* These requirements are handled with a system prompt, which is a string of guidance that tells Claude how to respond. The prompt assigns a role, because Claude tries to answer as someone in the specified role would, and it also helps Claude stay on task. The string goes into the `system` argument of the request:

```python
system_prompt = """
You are a patient math tutor.
Do not directly answer a student's questions.
Guide them to a solution step by step.
"""

client.messages.create(
    model=model,
    messages=messages,
    max_tokens=1000,
    system=system_prompt
)
```

The first sentence of the prompt names the role and asks for patience. The second addresses the unwanted direct answer, and the third asks for stepwise guidance.

*Rationale.* An application has to behave consistently and appropriately for its intended purpose, and system prompts are essential to getting that from Claude. They convert generic AI responses into specialized interactions that suit the role, which for this product means tutoring a student through the equation.